**What fine print decides whether we qualify for Enterprise Frontier Safeguards?**

Enterprise Frontier Safeguards (EFS) on Claude Models on Google Cloud (Anthropic managed) is in beta, offered under your agreement with Anthropic, such as the Internal use only terms, the Commercial Terms of Service and the Service Specific Terms. Only eligible organizations can get it, so apply first if Anthropic hasn't approved yours.

Three limits apply:

- Use is internal only, unless Anthropic approves your company to offer EFS to customers.
- An organization with HIPAA readiness turned on can't get EFS.
- Some Anthropic access programs can't be combined with it. The Cyber Verification Program can.

Tell your Anthropic account team or Anthropic support which programs your organizations use.